**Q: When Claude "connects" to one of our systems, it's really just working from a copy that got uploaded, isn't it?**

No. MCP Connectors give Claude access to a specific data source over the Model Context Protocol (MCP), an open standard that lets Claude query the provider's system directly rather than work off an uploaded copy.

Anthropic's guide to Claude for the legal industry says the distinction matters in legal work, where confidentiality and privilege must be preserved end to end. Among the connectors the guide lists for legal organizations are iManage and NetDocuments for document management, and Box and Datasite for deal rooms and transaction documents.